Step 6 of the Claude for Manufacturing `onboarding` skill, "Confirm sites", establishes whether the setup covers one plant or several. Four configuration groups are site-scoped: time, vocabulary, capability and machining data. Claude is told to ask those per site and to offer inheritance in place of repeating the interview. The inheritance rule itself is written in `reference/config-profile.md`.